# Hooks and the Monitor tool in Claude Code

Claude can start shell commands through the Bash tool, and also through the Monitor tool. From Claude Code v2.1.314, a `PreToolUse` or `PermissionRequest` hook whose matcher is a `Bash` matcher runs for Monitor's shell commands too. The plain value `Bash` counts as such a matcher, and so do `Bash|PowerShell`, `^Bash$` and `Bash.*`.

This coverage carries limited authority. The hook may deny a Monitor command or have Claude Code ask the user about it. Its `allow` decision has no effect, and neither does `updatedInput`, the output that rewrites a command. The coverage also has boundaries: a `Bash` matcher doesn't trigger for a Monitor WebSocket watch, and on `PostToolUse` it doesn't trigger for Monitor at all.

Full control requires a matcher that includes Monitor, such as `Bash|Monitor` or `.*`, or no matcher. The handler's `if` field, a permission rule that filters on tool name and arguments, then settles the outcome. Four combinations arise.

1. The matcher includes Monitor or is omitted, and `if` is absent or names Monitor, as in `Monitor(tail *)`. The hook is given the Monitor call's own input, and `allow` and `updatedInput` apply.
2. The matcher includes Monitor or is omitted, and `if` names Bash. The input is still the Monitor call's own, but `allow` and `updatedInput` have no effect.
3. The matcher is a `Bash` matcher without Monitor, and `if` is absent or names Bash, as in `Bash(tail *)`. The hook sees a Bash call, and the two outputs again have no effect.
4. The matcher is a `Bash` matcher without Monitor, and `if` names Monitor. The hook doesn't run.

Only the first combination can approve or rewrite a Monitor command. A condition like `Monitor(tail *)` is evaluated by the same matching rules as Bash commands.